Calendar resources in the Zoom Rooms Calendar API are nested under a calendar service, so every resource path includes `{serviceId}`. The Rooms reference in the Zoom plugin for Claude (anthropics/knowledge-work-plugins) lists four operations for them. On the collection path, `GET` lists a service's resources and `POST` adds one. On the path for a single `{resourceId}`, `GET` fetches it and `DELETE` removes it.

```
GET    /rooms/calendar/services/{serviceId}/resources                getCalendarResourcesByServiceId
POST   /rooms/calendar/services/{serviceId}/resources                addACalendarResourceToCalendarService
GET    /rooms/calendar/services/{serviceId}/resources/{resourceId}   getCalendarResourceById
DELETE /rooms/calendar/services/{serviceId}/resources/{resourceId}   deleteACalendarResource
```